**Outbound dependencies in modernize-preflight: what are they, and why list them?**

In Check 6 (Scope boundary) of the code-modernization plugin's `modernize-preflight` command, outbound dependencies are things inside `legacy/$system`, the directory holding the legacy code, that depend on source outside it. Project or module references, shared includes and a parent build file are the examples the command gives. They come up when the directory turns out to be a slice of a larger repository.

They get listed because the map and the delta catalog only see what is under `legacy/$system`. Each outbound dependency is one that those two would silently miss.